A sales director wants to measure how long the company takes to answer requests for pricing. Some of her older records show only a day of arrival, and others show a time with no indication of whose clock it was.

The claude-for-manufacturing plugin settles this on its intake form, the record that `customer-inquiry-intake` emits for `quote-build`. The header field `received_at` is required, and its type is a timestamp with zone. A bare date or a time without a zone does not match that type.

The contract gives the reason: `received_at` drives quote turnaround, which is the metric that chain 1, RFQ (request for quote) to quote, ships against. The customer's `response_deadline` is treated differently. It is a date that may be null, whereas `received_at` must be present on every intake form.